An IT team lead has pointed Terraform at one of her organization's roles and now asks where the results appear and how each entry reads. In the Anthropic Terraform provider (public beta), the `anthropic_beta_rbac_role_permissions` data source returns a read-only attributes list named `items`. Every item has two attributes. `action` is a String naming the action the permission grants on the resource. `resource` is a set of nested attributes describing what the permission applies to. Reading an entry means pairing the two: this action, on that resource.

```hcl
variable "rbac_role_id" {
  type = string
}

data "anthropic_beta_rbac_role_permissions" "role" {
  rbac_role_id = var.rbac_role_id
}

output "permissions" {
  value = data.anthropic_beta_rbac_role_permissions.role.items
}
```

Because `items` is read-only, she reads it from the data source and does not set it in the configuration.